Safety redaction can replace part of Claude's reasoning with a block of encrypted data that has no text to display. Such a block still has to go back to the Claude API along with the other thinking blocks. A Python filter like the following loses it, gives no warning, and leaves the turn broken:

```python
kept = [b for b in content if b["type"] == "thinking"]  # loses redacted blocks
```

The missing type is `redacted_thinking`, and it must be preserved alongside `thinking`.